**Backfilling a project's early sessions**

An organization-wide listing of remote sessions is not enough to backfill a project in Claude's new projects experience. It omits whatever started before the Claude Compliance API began covering such projects for that Claude Enterprise organization. One gap can remain however you ask, namely sessions begun before November 13, 2026. For the pre-coverage sessions, request the project by ID with the `project_ids[]` filter.